If someone alters the grants or settings behind your Google Cloud Storage bucket for Enterprise Frontier Safeguards (EFS, a Claude Platform beta) and the bucket stops working, repeat the setup file's apply with unchanged values. Confirm in the plan that nothing gets destroyed. One kind of damage is beyond an apply: a custom role that has been deleted. You have 7 days to recover that role, and the command is `gcloud iam roles undelete`.